To give everyone in an organization a Claude Cowork plugin without asking each person to install it, while still letting anyone turn it off, the marketplace owner has a specific choice to make at publishing time. The marketplace here is the organization's private catalog of company-approved plugins. Of the three ways a plugin can land for colleagues, the one that matches this need is "Installed by default."